Inequitable conduct, prosecution laches and assignor / licensee estoppel are three kinds of defense that go to whether a patent can be enforced. In a utility patent triage, each receives a flag and each is reserved for an attorney ("Each is attorney-only"). They are listed separately from the invalidity defenses in infringement-triage, the skill that Anthropic ships in the ip-legal plugin of its claude-for-legal repository.